# Design note: models and scale in a Claude Code dynamic workflow

**Context.** A dynamic workflow is a JavaScript script, written by Claude and executed by the Workflow tool's runtime in Claude Code, that spawns many subagents. This note covers what those agents receive, which model they use and how many can run.

**What each agent receives.** Every subagent is a complete Claude Code agent. It shares the session's working directory and is bound by the tool allowlist configured for the session. It begins with a clean context and sees nothing but the prompt the script supplies. Design consequence: put the input data in files in the working directory, and allow the tools the agents need.

**Model choice.** There are three levels of control.

| Goal | Mechanism |
|---|---|
| Use the session's model everywhere | Default behavior |
| Give a stage its own model | Ask for it in the prompt; the script routes that stage |
| Override every agent at once | Set the `CLAUDE_CODE_SUBAGENT_MODEL` environment variable |

Per-stage routing suits a workflow whose stages differ in difficulty. Mechanical extraction can go to a cheaper model, while hard judgment calls go to the strongest one.

**Scale.** The runtime enforces two separate limits. At most 16 agents run concurrently, and machines with limited CPU cores get fewer. A whole run is capped at 1,000 agents. Planning more work than the concurrency limit allows is acceptable: the extra work waits in a queue until a slot opens. A stage with 60 agents thus fits within the run cap and proceeds no more than 16 at a time.